Midway through a long renovation-estimating session, a contractor asked his assistant app for the exact tile measurement he had typed hours earlier. The assistant remembered the chosen tile and the plan for the bathroom, but the figure was gone. The app's developer had set it up on the Claude API to condense long conversations.

That behavior is expected of compaction, which summarizes a conversation nearing the context window limit and continues from the summary. The summary keeps the agent's goals, key decisions, facts and major discoveries. It does not preserve the specific sequence of actions or the exact wording of earlier turns, and it may drop specific numbers.

What the summary retains depends on the compaction prompt, the instruction that tells the summarizer what to keep. For an estimating app, the developer can write that prompt to ask that measurements and quantities be carried over.